Claude's Integrations, introduced by Anthropic on May 1, 2025, let Claude work with remote MCP servers across the web and desktop apps. MCP stands for Model Context Protocol, an open standard connecting AI apps to tools and data. Developers can build and host servers that enhance Claude's capabilities, and users can discover these servers and connect any number of them to Claude.